Marketplace validation is the step before connecting a marketplace that the Claude Enterprise Plugins API can perform. It checks marketplace content through either of two endpoints:

```http
POST /v1/organizations/plugin_marketplaces/validate_repository
POST /v1/organizations/plugin_marketplaces/validate_archive
```

The API has no call for creating a marketplace, connecting one to a repository, or deleting one. Those three actions are carried out in claude.ai.